Model Context Protocol (MCP) connects Claude to third-party tools, and skills teach Claude how to use those tools well. Anthropic drew this distinction in its December 19, 2025 article on skills and MCP servers, where it says that combining both lets builders create agents that follow their team's workflows instead of generic processes requiring constant correction. In Anthropic's example, an MCP connection to Notion lets Claude search a workspace, and a meeting prep skill adds which pages to pull from and how to format the prep document.